Three AWS values sit in the terminal of a developer building a comic-book translation tool: an access key ID, a secret key and a session token. She is unsure how to hand them to cURL so that Claude will answer.

Amazon Bedrock's `bedrock-runtime` endpoint authenticates with SigV4, AWS's request-signing scheme, which cURL performs through `--aws-sigv4`. The key ID and secret travel together in `-u`, joined by a colon. The session token goes separately in the `x-amz-security-token` header, and `content-type: application/json` describes the body. This call reaches Claude Opus 5.6 on the global endpoint:

```bash
curl https://bedrock-runtime.us-west-2.amazonaws.com/model/global.anthropic.claude-opus-5-6/invoke \
  --aws-sigv4 "aws:amz:us-west-2:bedrock" \
  -u "$AWS_ACCESS_KEY_ID:$AWS_SECRET_ACCESS_KEY" \
  -H "x-amz-security-token: $AWS_SESSION_TOKEN" \
  -H "content-type: application/json" \
  -d '{
    "anthropic_version": "bedrock-2023-05-31",
    "max_tokens": 1024,
    "messages": [{"role": "user", "content": "Hello, world"}]
  }'
```

A US regional model ID uses the same authentication flags.